"What are the liability risks in this agreement?" is a question a user can put in everyday words, without typing a command. So is the request "Review this NDA for red flags". Both appear as examples in a Claude plugin marketplace listing, where they are given in addition to the `/review-contract` command for analyzing contracts. The listing is for the LegalZoom plugin.